**Who operates the proxy for Claude Tag traffic**

Two separate proxies in Claude Tag can be told apart by who runs them. If sessions use an Anthropic-hosted environment, Anthropic operates the layer that adds credentials to outbound requests, and that layer is called Agent Proxy. If an organization runs a proxy inside its own network to carry the outbound traffic of sessions in a self-hosted environment, that proxy is a self-hosted Agent Proxy.